**Q: My Zoom backend job works fine for a while and then its token stops being valid. I went looking for a refresh token in the response and there isn't one. What am I supposed to do?**

If you're on Server-to-Server (S2S) OAuth, that is how the flow works. An S2S access token lasts 1 hour, and Zoom issues no refresh token with it. When the token expires, the app simply requests a new one.

The OAuth flows guide in the Zoom plugin, a partner-built Claude plugin in the anthropics/knowledge-work-plugins repository, recommends caching the token with a TTL (a time-to-live, after which the cached value is dropped). Your job can then reuse the token while it is valid and fetch another once it lapses.